Cowork in Claude Desktop runs shell commands inside a virtual machine, and the image for that machine comes from an Anthropic host. The same host supplies Claude Desktop app updates and the Claude Code binary. When administrators prepare macOS and Windows computers for local Cowork sessions under the HIPAA configuration on Claude Enterprise plans, their proxy and firewall need to allow that host, `downloads.claude.ai`.